**Q: If I give Claude web search and code execution, I assume I have to stand up my own sandbox to run the Python? And does it only search once at the start?**

No on both points. The code execution tool on Claude Platform runs server-side, so there is no client-side sandbox for you to manage. That differs from the bash and text editor tools, which your application executes.

As for ordering, the typical flow in a research agent is to search, run code over the results, and then optionally search again if the first pass surfaced a gap. An agent comparing quarterly earnings across cloud providers might tabulate what it found, notice that one provider's figures are missing, and run another search to fill that hole.